**`SSL certificate verification failed` and related Claude Code messages**

`SSL certificate verification failed` is a network error in Claude Code. The network category also covers these certificate failures:

- `Self-signed certificate detected`
- `unable to get local issuer certificate`
- `SSL certificate error (...)` during login or startup
- an SSL certificate error containing `PERMITTED_VIOLATION`, `EXCLUDED_VIOLATION`, `NAME_CONSTRAINTS_WITHOUT_SANS` or `UNSUPPORTED_CONSTRAINT_TYPE`